`delivery_health` gains a `traces` level in Claude API telemetry destination responses when a request omits the `anthropic-beta: telemetry-destinations-2026-08-11` header, and the delete response renames its identifier. Telemetry destinations are the OTLP endpoints that receive OpenTelemetry spans. The four changes:

- `delivery_health.last_error` becomes `delivery_health.traces.last_error`.
- `delivery_health.last_success_at` becomes `delivery_health.traces.last_success_at`.
- `delivery_health.last_error_at` becomes `delivery_health.traces.last_error_at`.
- `id` in the response to a delete request becomes `telemetry_destination_id`.